**My Go program gets its work through `ant beta:worker poll --on-work`. Must I fill in all the IDs when I call `HandleItem`?**

Not the ones the command already provides. In the Anthropic Go SDK's self-hosted managed-agents worker, `worker.HandleItem` handles one work item that has already been claimed, and empty `environments.HandleItemOptions` fields fall back to four environment variables:

- `ANTHROPIC_WORK_ID`
- `ANTHROPIC_ENVIRONMENT_ID`
- `ANTHROPIC_SESSION_ID`
- `ANTHROPIC_ENVIRONMENT_KEY`

`ant beta:worker poll --on-work` sets all four, so you can leave those fields empty:

```go
worker.HandleItem(ctx, environments.HandleItemOptions{})
```

The `worker` value comes from `environments.NewEnvironmentWorker`, in `github.com/anthropics/anthropic-sdk-go/v2/lib/environments`.